**Halfway through a Vertex AI integration I found out web fetch isn't there. What now, and how do I avoid this next time?**

You have two routes when a platform lacks a Claude feature: use the first-party Claude API surface for it, or solve the problem with a different approach. Web fetch is indeed not supported on Google Cloud Vertex AI, while it is GA on the first-party Claude API.

To avoid a repeat, check availability before writing code. That applies to the three third-party platforms (Amazon Bedrock, Vertex AI and Microsoft Foundry) and also to Claude Platform on AWS. List the features your design needs, confirm each one for your target platform, and read the caveats too. Vertex AI, for example, offers only the basic `web_search_20250305` version of web search.